The server half is running on GKE, and a podcast network's developer now needs somewhere for a show-notes agent to execute shell commands. In self-hosted Claude Managed Agents, that place is the sandboxes chart, which runs a dispatcher and one sandbox pod per session in the namespace `cma`.

Its settings go in `cma-values.yaml`:

```yaml
platform: gke
release: 1.2.3   # same line as in cma-server-values.yaml
image:
  registry: us-docker.pkg.dev/my-project/cma
egress:
  mode: publicInternet
  clusterCIDRs:
    - 203.0.113.10/32   # the cluster's API endpoint
  cmaServer:
    pods:
      namespace: cma-server
      matchLabels:
        anthropic.com/role: server
    port: 8400
```

Copy the `release` line from the server's values file. Like the server chart, this chart refuses `helm upgrade` without it. With `publicInternet`, sandbox code can send any data it can read to the internet, so pick a narrower mode before installing if agents handle sensitive data or untrusted content. Install from the release archive's top directory:

```bash
helm install cma kubernetes/chart --namespace cma -f cma-values.yaml --wait
```